An unusual artifact format may fall outside what the full hill-climbing eval viewer displays out of the box, which is `image`, `svg`, `html`, `pdf`, `json` and `text`. Supporting it means changing the viewer's frontend, whose sources do not come extracted with the claude-api skill. The change is finished by running `frontend/scripts/build.sh` to rebuild, and the code to edit beforehand is in `report/frontend/atoms.jsx`, in the component named `ArtifactView`.